Before shipping instructions that help Claude draft tenancy notices for an allotment-garden association, a volunteer developer wants a short checklist. She has no idea what "good" means for this kind of file.

For an Agent Skill on Claude Platform, good means three things: concise, well-structured, and tested with real usage. The aim behind all three is that Claude can discover the Skill and use it effectively.

She applies them in turn. For concision, she removes context that Claude already has. For structure, she checks that the YAML frontmatter of `SKILL.md` has both required fields, `name` and `description`, and that the description says what the Skill does and when to use it. For testing, she runs real plot-holder requests through the Skill on each model that she plans to use, since effectiveness depends on the underlying model.